A meal planning app gets two kinds of request through its PHP backend: quick ones such as "swap rice for quinoa", and hard ones such as a week of dinners under a budget using only what is in the pantry. The developer has been writing keyword rules to guess which requests deserve careful reasoning.

Adaptive thinking removes the guesswork, because Claude decides dynamically when to think and how much. It is the recommended extended thinking mode for Claude 4.6 and later models: Fable and Mythos 5, 5.1 and 5.2, Opus 4.6+, and Sonnet 4.6+. In the Anthropic PHP SDK it is one argument to `$client->messages->create(...)`:

```php
$message = $client->messages->create(
    model: 'claude-opus-5-6',
    maxTokens: 16000,
    thinking: ['type' => 'adaptive'],
    messages: [
        ['role' => 'user', 'content' => $request],
    ],
);
```

The keyword rules can go, and both kinds of request travel through this same call.